**Decision guide: which Scholar Sidekick tool fits the task?**

The Scholar Sidekick MCP plugin, listed in the Claude marketplace, offers six tools: `resolveIdentifier`, `formatCitation`, `exportCitation`, `checkRetraction`, `checkOpenAccess` and `verifyCitation`. The right one depends on what you have and what you need.

**You have only an identifier and need the bibliographic details.** Use `resolveIdentifier`. First confirm that your identifier is a supported type: a DOI, PMID, PMCID, ISBN, arXiv identifier, ISSN, NASA ADS bibcode or WHO IRIS URL.

**A reference must be written out in a citation style.** Use `formatCitation`.

**The references are needed in a bibliographic export format.** Use `exportCitation`. Its nine formats are CSV, Zotero RDF, MEDLINE, RefWorks, EndNote (in XML and Refer forms), CSL JSON, RIS and BibTeX.

**You want to read a work and need a legal copy.** Use `checkOpenAccess`. Relying on Unpaywall, it reports the citation's open-access status and gives the best legal URL, which may be a landing page or a PDF.

**Your concern is the reliability of a citation.** Use `checkRetraction` for the retraction check and `verifyCitation` for the citation-verification check.

**You want to know how a formatted citation was produced.** No separate tool is needed. Each formatted response carries a provenance metadata block, meaning information about the origin of the output. Its fields are `formatter`, `styleUsed`, `requestId` and `warnings`, and they let you see exactly which engine produced each citation.